A moderator has just finished twenty hour-long interviews with home cooks. He needs the gist of each conversation, an answer to what people said about meal prices, and proof of where each quote came from. Quillit, the Civicom research product that uses Claude, covers all three tasks. It uses Claude to summarize interview transcripts, distilling key points from lengthy conversations. It lets researchers query their qualitative data by asking specific questions about it. It also generates contextual citations, which are precise references to transcripts and video recordings. Anthropic's case study on Quillit says this approach lets researchers gain deeper insights in significantly less time.